Hearing that the signing key for the Access Transparency transparency log (beta) will rotate, a developer at a warehouse-robotics company drafts a plan to discard his saved starting point and recheck the full history from scratch. That work is unnecessary.

His starting point is a checkpoint, a signed statement that commits to every log entry so far. Saved checkpoints stay valid starting points after a rotation, because the append-only proof from a saved checkpoint to a new one does not depend on which key signed the saved one.

Two checks carry him across the change:

1. Verify one checkpoint signed by the new key.
2. Verify a consistency proof, which shows that the log only grew, leading from the saved checkpoint to that new one.

Since a checkpoint commits to the whole history, the two checks together also cover every earlier entry.